**Troubleshooting: event streams in Claude Managed Agents sessions with async tools**

These entries apply to Claude Managed Agents sessions created with async tools (beta), where the agent writes short scripts that call its tools and Anthropic's servers run the scripts.

**Symptom: unrelated events appear between a tool call and its result.**
This ordering is expected. The agent continues with other work while a call runs, and events from that work can land between the call and its result. A client that assumes the result follows the call immediately is relying on an order that async tools don't keep.

**Symptom: no event shows the script that the agent wrote.**
No such event exists. A call that runs emits the same event types as it would in any other session, and neither a script nor its output appears in any event. The tool's result goes to the script that made the call, and the agent reads the script's output.

**Symptom: a call has no result yet.**
A call is *open* until it has a result. Check whether it also *waits on you*, which means it needs a confirmation or a result from your application. In a self-hosted sandbox, it may be your worker that owes the answer. The client has to answer each of these calls when its event arrives, and an older client might need changes to do so.

**Symptom: a long call reached its time limit.**
Turning on async tools doesn't lift time limits. Each call keeps its limit, with the exception of calls that run as MCP Tasks.